**Where to see MCP connection attempts and tool call errors**

Connection attempts to a Model Context Protocol (MCP) server, the logs of tool discovery, authentication flows and errors from tool calls are the four items that a Claude Code plugin developer should look for when debugging an integration. Plugin-dev's mcp-integration skill directs developers to find them in Claude Code's debug logging, which is switched on by running `claude --debug`.